A school district's operations director, Tomás, returns from two weeks of leave. He needs to find where a bus contract came up, learn what the recent planning sessions concluded, and see which follow-up tasks came out of them. He would like to ask in ordinary sentences.

Fellow.ai, a plugin in the Claude marketplace, describes itself as covering all three needs. According to its listing, Fellow "connects Claude to your meeting ecosystem," and through that connection a user can search transcripts, pull key insights from meeting summaries, and track action items. The listing says these jobs are done with natural-language queries, meaning questions phrased in everyday wording.

Going by that description, Tomás would ask Claude for transcripts mentioning the bus contract, then for the main points in the planning summaries, and finally for the action items from those sessions.